**`repos_added` and `repos_removed` under "all" access**

`repos_added` and `repos_removed` normally list the GitHub repositories that a Claude Code agent proxy profile (a named bundle of access policy) gained or lost write access to. They appear in `github_access_changes` on the `ccr_agent_proxy_profile_updated` activity of the Claude Compliance API, `GET /v1/compliance/activities`. Both are empty when the change involves the "all" access mode. The reason is that "all", a legacy mode that can no longer be assigned, grants every repository regardless of any explicit list.